A release manager at a travel agency spent an afternoon reading through the rendered Kubernetes manifests that connect Claude to the agency's booking tools. Weeks later, a teammate submits an upgrade script for a small settings change, and the command names no chart version.

The deployment is MCP Tunnels, the private beta feature that links Claude to MCP servers in a private network, installed from Anthropic's Helm chart. Every `helm upgrade` of that chart should specify `--version`. When the flag is missing, Helm pulls the latest chart version from the registry, and that may not be the version the release manager reviewed. She asks for the script to pin version 0.1.0, the one she read:

```shell
helm upgrade mcp-tunnel \
  oci://us-docker.pkg.dev/anthropic-public-registry/charts/mcp-tunnel \
  --version 0.1.0 \
  -n mcp-tunnel \
  -f values.yaml
```